**Q: Could someone show me what asking a user for their GitHub username looks like with MCP's multi round-trip design?**

MCP proposal SEP-2322 (created 2026-02-03) uses that very example. The server places a form-mode elicitation request in `inputRequests` under a key it chooses:

```json5
"inputRequests": {
  "github_login": {
    "method": "elicitation/create",
    "params": {
      "mode": "form",
      "message": "Please provide your GitHub username",
      "requestedSchema": {
        "type": "object",
        "properties": { "name": { "type": "string" } },
        "required": ["name"]
      }
    }
  }
}
```

The client then answers with an `ElicitResult` under the same key:

```json5
"inputResponses": {
  "github_login": {
    "action": "accept",
    "content": { "name": "octocat" }
  }
}
```

The `name` in `content` is the field that `requestedSchema` required. This shape comes from a Final proposal preserved as a historical record, and the current MCP specification is authoritative.